**Claude Security GitHub Action: how long a scan takes**

The Claude Security GitHub Action, the CI form of the Claude Security plugin for Claude Code, has a different expected running time for each of its two modes. A pull request review, which scans only a pull request's changes, takes minutes to tens of minutes, based on the size of the pull request. A scheduled scan, which covers the whole repository, takes minutes to hours, based on repository size and model.